**A pairing session on a slow tutoring app built with Claude Opus 5**

**Ren:** Replies are slow and cost too much. I planned to set `thinking.display` to `"omitted"`.

**Dana:** That setting removes thinking text from responses. It doesn't alter what Claude generates or what's billed. And Claude Opus 5 already defaults to `"omitted"`. So do Fable 5.2, 5.1 and 5, Mythos 5.2, 5.1, 5 and Preview, Opus 5.6, 5.5, 4.8 and 4.7, Sonnet 5.6, 5.5 and 5, and Haiku 5.5. Only Opus 4.6, Sonnet 4.6, Opus 4.5 and Haiku 4.5 default to `"summarized"`.

**Ren:** Then what brings cost down?

**Dana:** Effort. The `thinking` field decides whether Claude thinks in thinking blocks. Effort decides how much work the entire response gets, so lowering it shrinks thinking along with everything else:

```json
{
  "model": "claude-opus-5",
  "max_tokens": 8000,
  "thinking": {"type": "adaptive"},
  "output_config": {"effort": "low"}
}
```

**Ren:** And if the proofs need deeper reasoning?

**Dana:** Raise effort first, then steer thinking from the prompt.

**Ren:** Does low effort guarantee a ceiling?

**Dana:** No. The hard limit on output is `max_tokens`. If you later run an agent loop and want a target for all of it, that's a task budget.

**Ren:** We send the Claude API `thread` field. Could I switch thinking to `"disabled"` partway through a lesson?

**Dana:** Not within that message thread. The `thinking` configuration stays fixed there, with two exceptions: `display` and `block_binding`. You could turn on `"summarized"` midway to inspect the reasoning. `block_binding` needs the `thinking-binding-controls-2026-08-01` beta.